**Q: We hold a US trademark registration, so we're covered abroad too, no? And same for copyright damages?**

No on both, according to the cease-desist skill in the ip-legal plugin of Anthropic's claude-for-legal repository. The skill states that trademark rights are territorial and that "a US registration does not travel," so it doesn't extend to other countries. Copyright is different in that it is multilateral under Berne, but the skill notes that copyright enforcement is still jurisdiction-specific. Statutory remedies, including US §504 statutory damages, turn on local law.